**Q: Max page size for the local sessions list? I only get 100 per call.**

You are seeing the default. On the Claude Compliance API endpoint `GET /v1/compliance/apps/sessions/local`, the `limit` query parameter sets the maximum number of results. It defaults to 100 and accepts values from a minimum of 1 to a maximum of 500. This request asks for the largest page:

```bash
curl "https://api.anthropic.com/v1/compliance/apps/sessions/local?limit=500" \
    -H 'anthropic-version: 2026-10-21' \
    -H "Authorization: Bearer $ANTHROPIC_COMPLIANCE_API_KEY"
```

To read more than 500 sessions, pass the response's `next_page` cursor as the `page` parameter on the following request.